**My API key is a service account key scoped to our whole organization. Does the Anthropic PHP SDK need anything more than the key?**

It needs the workspace too. When the key is a personal or service account key scoped to the organization, set the workspace ID in the `anthropic-workspace-id` request header on your Claude API calls. That condition is about the key's type and scope, so check both when deciding whether the header applies to you.

API keys are also not the only way to authenticate from the Anthropic PHP SDK. Workload Identity Federation is among the available authentication options.